You have just saved an OpenTelemetry destination, the Claude Console setting that names your observability platform's OTLP endpoint and credentials, and you want evidence that Claude API spans can reach it. The Console has already taken you to the destination's page. From there, a test delivery produces a message stating that the span was received or describing the failure. Finish by searching your observability platform for a span called `anthropic.test`. The button that triggers this delivery is **Send test**.